**From everyday wording to a scheduled notification**

Turning a conversational reminder request into an actual scheduled notification takes three capabilities: knowing the present date and time, adding a duration to it accurately, and creating the reminder. Claude can make that conversion once a developer supplies a custom tool for each capability. This is the end result of the reminder project in the Claude Academy course "Claude with Google Cloud's Vertex AI", whose tools get the current date time, add duration to date time, and set a reminder.